A settlement agreement, final order or dismissal can be tied to a matter's closing record by giving its path. Doing so is optional: the user is prompted for the path if it is available, and it is not a requirement for closing. This prompt is one step of matter-close, the skill that closes litigation matters in the litigation-legal plugin found in Anthropic's claude-for-legal GitHub repository.